**Q: For a Zoom chatbot there's no refresh token to store, so I just ask for a new access token when the old one runs out, right?**

That's right. Zoom's Client Authorization (Chatbot) flow, the `client_credentials` OAuth flow for Team Chat bots, issues an access token that lasts 1 hour and provides no refresh token. When the token expires, the app requests a new one. According to the Zoom plugin's OAuth flows guide, the credentials required are the app's Client ID and Client Secret, and the same pair is used for the first token request and for each replacement after the hour is up.